**Does hosting the sandbox yourself confine web search and fetch?**

It does not. In Claude Managed Agents (beta header `managed-agents-2026-04-01`), searching and fetching happen on Anthropic's servers, outside the sandbox, and a self-hosted environment leaves `web_search` and `web_fetch` unlimited. The same is true of `unrestricted` networking. A developer who wants tighter control sets a per-tool domain list on each web tool. The environment setup that does constrain these tools is a cloud environment with `limited` networking, through its `allowed_hosts` list, and per-tool lists add restrictions on top of it.